**Q: I paste spreadsheet exports straight into my Claude prompts. It's expensive and the answers are often wrong. Do I need a bigger model?**

Try changing how the data reaches Claude first. On Claude Platform you can handle data files through code execution, so the model works on the file by running code. Anthropic tested this on a data task with 25 questions: cost fell by 92%, the run was faster, and accuracy rose from 7 correct answers to all 25.

Keep one condition in mind. That 92% was measured with prompt caching turned off, so it describes an uncached workload. If you already use caching, run your own comparison of cost and correctness before counting on that figure.